A smoke test for a real-estate appraisal tool checks that Claude answered, then looks in the reply for the customer label that went out with the call. The label is nowhere in the reply, and the developer can't tell whether that signals a problem.

It's expected. The label is a user profile ID, sent in the `anthropic-user-profile-id` header to attribute a request to one end customer, and a Claude API response doesn't repeat it. Success therefore proves nothing about attribution. A missed code path can leave the ID out, and a proxy or gateway can drop the header.

Logging the ID with each request helps, because the team can count end-customer requests that went out without one. Those logs show what was sent, though, not what arrived. Arrival needs a separate check, such as sending a malformed ID like `not-a-profile` and seeing whether a `400` comes back.